**Q: Our GitHub Actions pipeline needs to call Claude. I was going to store my personal key as a CI secret, but it feels wrong for the pipeline to run as me. Is there something better?**

Workload Identity Federation is the method the Claude API offers for this case, for organizations in the Claude Console. Choose it for code in CI, or on a server or cluster, as long as an identity provider is available. An identity provider is a service that hands your workload a signed token stating what the workload is, and GitHub Actions does this.

Your pipeline then calls Claude as a service account, meaning a named identity inside your organization that doesn't correspond to a person. Access is limited to one workspace and uses short-lived tokens. An organization admin does the setup in the Claude Console.